**Q: I'm writing types for the response when listing a federation rule's workspaces. What's the top-level shape?**

The Claude API's List Federation Rule Workspaces endpoint (`GET /v1/organizations/federation_rules/{federation_rule_id}/workspaces`) returns an object with two fields. `data` is an array of `FederationRuleWorkspace` objects, covering the workspaces where the rule is explicitly enabled. `next_page` is typed as string or null and described as an opaque cursor for the next page, but on this endpoint it is always `null`, since all enablements come in one response. Model it as a nullable string to match the declared type, and don't build paging logic on it. Calling the endpoint takes an `org:admin` OAuth access token; Admin API keys are not accepted.